**Q: I've seen the prospecting tools in Lusha's Claude plugin. Am I right that it also has separate tools for signals and for recommendations?**

Yes, the Lusha plugin for Claude has both groups. Six tools handle signals. Three are for contacts: `signals_contacts_get`, `signals_contacts_search` and `signals_contact_filters`. Three are for companies: `signals_companies_get`, `signals_companies_search` and `signals_company_filters`. The signal filter tools use the singular forms "contact" and "company" in their names. Four tools handle recommendations: `recommendations_companies`, `recommendations_companies_filters`, `recommendations_contacts` and `recommendations_contacts_filters`. Lusha's marketplace listing also includes `website_visits_search`, `account_usage` and `purchase_options`. These 13 tools are part of the plugin's total of 24.